**Q: We route Claude Tag's outbound requests through a self-hosted Agent Proxy. What exactly does each network event contain? Headers?**

No headers. A network event is an entry in the **Network events** export on the **Activity** page. Anthropic can keep one, on a best-effort basis, when it allows a request and for most requests it refuses. Every event holds:

- the host
- for a check on one request, the method and the path without the query string
- Anthropic's decision, and the reason for a refusal
- the rule and credential that applied, including the credential's name
- the time
- IDs for the session, its Slack threads, the members who posted in them, and the Claude accounts that own and started the session

Organizations with some compliance settings get no events.